**If I don't know which business to ring, PlaceCall can come up with some options for me, right?**

Yes. PlaceCall, the Claude marketplace plugin that calls US businesses with an AI caller, can suggest businesses to call for your request. Each suggestion arrives with two things: a phone number and a ready-to-use brief for the call. That means you can start from the request itself without having a business name or number in hand. Place suggestions use prepaid credits from your PlaceCall account, just as calls do, and a suggested business is only called after you confirm its number and brief.